**Q: I'm looking through the Claude Academy course for Vertex AI and I can't tell where prompt caching or working with pictures would be taught. Which part should I open?**

Open the "Features of Claude" module of "Claude with Google Cloud's Vertex AI". Pictures are handled in the "Image support" lesson. Caching gets three lessons of its own: "Prompt caching", "Rules of prompt caching" and "Prompt caching in action". The same module also teaches extended thinking and citations. It sits between the Retrieval Augmented Generation module and the Model Context Protocol module, and it closes with a quiz on features of Claude.